# Reviewing a clinical-note-extract Schema: Four Mistakes to Catch

Anthropic's anthropics/healthcare repository ships a healthcare plugin whose clinical-note-extract skill reads clinical notes against a schema. Each schema field has a `desc` line describing the variable and may have a `check` that validates the value afterward. A worker subagent does the extraction. The skill's guidance identifies several ways a draft schema can go wrong.

**The description speaks in schema terms.** A `desc` such as "ICD-10-CM code for primary dx." is written in the schema's language. The skill says that "Primary diagnosis as the clinician stated it" extracts better, and it recommends the note's language generally.

**The field asks for many values.** One field equals one value, so an entry for "all medications" needs splitting. The remedy has two runs: the first captures the list as free text, and the second uses a per-item schema derived from that list.

**The date expects more precision than the note offers.** Dates are captured at whatever precision the note provides. A note that says "June 2020" yields `"2020-06"`, and the skill forbids inventing a day. The parameterless `date` check follows the same standard, confirming that the value parses as a date at the note's precision:

```json
"test_date": { "desc": "date the PFTs were performed", "check": {"kind": "date"} }
```

**The check gives away the answer.** Nothing in the schema is hidden from the worker, which reads all of it. Listing candidate codes in `check.values` for an `enum` check exposes them, and the skill calls that a leak. Answers should be kept out of `check`.